Two sibling organizations under one Claude Enterprise parent share groups but not custom roles. Take a role ID that belongs to the sibling, try to fetch it through the Admin API with your key, and the answer is 404. The cause is that each organization keeps its own role catalog, so such a 404 can simply mean the role is in another organization's catalog.